**Q: We already set `inferenceCredentialHelper` in Claude Desktop on 3P, so the MCP servers we deploy will authenticate with that same token, right?**

They won't. In Claude Desktop on 3P, `inferenceCredentialHelper` names an executable that prints a token for the inference connection, meaning the connection to your configured inference provider. It supplies credentials for that connection only.

An MCP server deployed through `managedMcpServers` uses a different key, `headersHelper`, which is set per server. If one of your managed MCP servers needs short-lived credentials, configure `headersHelper` for that server. Keep `inferenceCredentialHelper` for the inference token, and don't expect changes to it to supply credentials to your MCP servers.